`web_tools.allowed_domains` and `web_tools.blocked_domains` are two domain settings for web tools on a self-hosted Claude Managed Agents server. With `web_tools.allowed_domains`, agents are confined to the domains in the list along with their subdomains. With `web_tools.blocked_domains`, the domains in the list are blocked. A server can use one setting or the other, but the two can't be combined.